Playlist descriptions for a music-discovery app come back clean on every current Claude model the developer tries. Since no request fails, she concludes that her years-old request settings are fine and starts logging costs.

Success is weak evidence here. Legacy thinking configurations can go wrong in two ways. A dated budget-tokens shape, planted in one measured migration, was rejected at the field level on every current model, so it had to be rewritten at once. The period-correct legacy form runs everywhere and inflates cost instead of crashing. That second case is worse, because nothing forces a developer to notice it, and it corrupts the cost comparisons that follow.

She should check every request parameter against the current Claude API surface, using the model-migration guide, and run the `prompt-audit` procedure on the prompt. Both come before any measurement she intends to keep.